`name` validation for an Agent Skill applies four rules to the value set in the YAML frontmatter of `SKILL.md`, the Skill's main file:

* The value is no longer than 64 characters.
* It consists only of lowercase letters, numbers and hyphens.
* It includes no XML tags.
* It uses no reserved words.

A value like `pdf-form-2` satisfies the length and character rules. `PDF-Form-2` breaks the character rule through its uppercase letters, `pdf_form_2` through its underscores, and `pdf form 2` through its spaces.